**Q: If I delete a credential from a Claude Tag Bundle, that kills the secret everywhere immediately, yes?**

No. Deleting the credential does not revoke the secret at the service it belongs to, and Claude Tag stops sending it within about a minute rather than at a guaranteed instant.

Delete Bundle Credential is part of the Claude Tag beta API:

```
DELETE /v1/organizations/claude_tag/bundles/{bundle_id}/credentials/{credential_id}
```

It removes the credential from the Bundle, the set of grants attached to Slack channels or workspaces, together with the access to hosts that the credential gave. Revoking the secret is a separate matter from this request. You cannot undo a deletion.